**Q: Managed Agents session says `running`, but the thread I'm watching is doing nothing. Bug?**

Probably not. In Claude Managed Agents (beta), each agent works in its own session thread, and the session's `status` (`Status` in C# and Go) aggregates the activity of all agents. A single thread in the `running` state is enough to make the whole session `running`. A running workflow run can also hold the session at `running`, even during a stretch when none of its threads is working. The session is `idle` when no thread is working and a thread is waiting on your client.